**Which jobs running as the service account survive `disable_operator_only_auth`?**

*We have three: a sync that manages user profiles, evals that we pay for, and a nightly summarizer billed to each customer.*

The first two keep running. With `disable_operator_only_auth` on for a Linked billing app (Claude Platform OAuth, a Beta Service), the operator service account can still manage user profiles and send the requests that you pay for.

The summarizer has to change. A request from the service account alone that sets `bill_to: "user_profile"` for a linked customer gets `403 user_profile_not_billable`. Move that job to each customer's own OAuth access token, which becomes the only credential able to bill them.